**Commands in a Claude plugin**

A command is a single Markdown file under a Claude plugin's `commands/` directory, with a `description` in its frontmatter. In Cowork and Claude Code, a user runs it by typing its name, such as `/expense-reports:summarize`. In chat, the command loads as a skill, and Claude applies it when the task fits. This command summarizes a month's expenses:

```markdown
---
description: Summarize this month's expense reports
---

List this month's expense reports with their totals and approval status, then summarize them in three sentences.
```